Three browser tabs, a half-finished JSON file and a notepad full of steps: this is how the developer of a plant-care reminder app has been trying to hook the company's own AWS key up to Claude. She already has Claude Code open in another window for everyday work and wonders whether it could carry some of the load.

It can. What she is configuring is customer-managed encryption keys (CMEK) with AWS KMS, where her organization creates the key and gives Anthropic access to it. Claude Code helps with this setup when given the following prompt:

```text
/claude-api help me configure a customer-managed encryption key with AWS KMS
```

The usual prerequisites still hold. CMEK has to be turned on for her organization, and an organization whose Claude Console sidebar shows **Account managed by AWS** uses the separate setup for Claude Platform on AWS.